**Should each computer use result go back in its own user message?**

*Claude returned three actions in one response, and I was going to append three user turns, one per result.*

Send them together in a single user message. Anthropic's sample Python agent loop for the Claude computer use tool does this after each `client.messages.create` call:

```python
messages.append({"role": "assistant", "content": response.content})

tool_results = process_tool_calls(response)
if not tool_results:
    return messages

messages.append({"role": "user", "content": tool_results})
```

Claude's turn is recorded first, as an assistant message holding `response.content`. Next, the `process_tool_calls` helper runs the requested actions in order and collects their results. An empty collection means there was no more tool use, so the loop returns the history. Otherwise the whole `tool_results` list, all three results in your case, becomes the content of one user message.